Six plugins live in subfolders of Daniel's repository, and this platform engineer has started writing a shell loop to check each plugin's manifest one at a time.

For plugins stored inside a Claude Code plugin marketplace, one command on the marketplace directory already covers their manifests:

```bash
claude plugin validate ./my-marketplace
```

Besides checking `marketplace.json`, the catalog file, it examines the `plugin.json` manifest of each relative-path plugin. That means each entry whose `source` is a path string such as `"./plugins/my-first-plugin"`. Problems appear in the form `plugins[N] plugin.json → <field>: <message>`, which points Daniel to the entry in the `plugins` array, the field at fault, and what is wrong with it.

The command reads only files inside the marketplace directory. A plugin with a remote source such as `github` is first fetched at install, so its manifest is outside this check.